# Reference cards: fields with conditions in the Claude Agent SDK for TypeScript

Each card names a field, the release that added it, where it appears, and the rule that governs it. A capability is a named feature flag that tells a host what the session supports.

**`unanswered`** (0.3.312)
This field belongs in the per-question `annotations` of an answer to the AskUserQuestion tool. It takes `skipped`, `replied_in_chat` or `dismissed`. The host sends it, and must do so only when `system/init` lists the capability `ask_user_question_unanswered_v1`.

**`wakeup_source`** (0.3.307)
The `started` frame of `command_lifecycle` carries this field for a scheduled wakeup or a scheduled task. It lets a host tell which one fired. Its capability is `lifecycle_wakeup_source_v1`.

**`scheduled_for`** (0.3.307)
This field arrived alongside `wakeup_source`, in the same frame and under the same capability, and it is sent for a wakeup.

**`supportedDialogKinds`** (0.3.307)
The browser SDK's `query()` accepts this list and sends it on `initialize`. A non-empty list cannot stand alone, because it requires `onUserDialog`.

**`cacheCreationEphemeral5mInputTokens` and `cacheCreationEphemeral1hInputTokens`** (0.3.311)
Both are fields of `ModelUsage`. They divide `cacheCreationInputTokens` by cache lifetime, so they are a breakdown of that count. Adding them on top of it would count the same tokens twice.

The direction differs from card to card: the host supplies `unanswered` and `supportedDialogKinds`, and it reads the others.